Claude Code's Web Fetch domain check is one reason that a device running Claude Desktop on third-party (3P) contacts `api.anthropic.com`. A firewall team needs to allow the host for this purpose when two conditions both hold. The first is that Code sessions are able to use Web Fetch. The second concerns a configuration key: the requirement applies whenever `skipWebFetchPreflight` is not set to `true`.